After the active Tunnels API keys are revoked, what comes next if an Owner's account might be in someone else's hands? The question applies equally to a cluster or host, on a Claude Enterprise research preview MCP tunnel that shows a **Beta token** or the words "Use connect tokens for this tunnel." Each tunnel needs to be checked, and that check is built into the next step. That step is the procedure for responding to a compromised MCP tunnel.